**`error.details.error_code` on Create Skill**

`error.details.error_code` is the place in the response body where the Claude API's Create Skill endpoint (`POST /v1/skills`) reports its specific error codes. Five of them come with HTTP status 400: `claude_code_key_creator_not_member`, `cmek_key_disabled`, `cmek_key_network_blocked`, `organization_on_hold` and `storage_quota_exceeded`. One comes with HTTP status 503: `cmek_context_unavailable`. Besides these, the endpoint can return the general HTTP errors that any method may return.